Filtering the Compliance API local session results to the `product_surface` value `claude_in_chrome` yields only conversations that ran on the user's machine, either in the classic side panel or from a scheduled shortcut, meaning a saved prompt run on a schedule. Side panel conversations can also run as cloud Cowork sessions, found at the remote session endpoints under `cowork_remote`, or as chats in the unified Claude experience, found at the chat endpoints. A Claude Enterprise organization may have more than one kind, so its Claude in Chrome export should include each.